When Claude Code needs to look at a source file, a screenshot, a PDF report, or a Jupyter notebook, one built-in tool covers all four. It accepts a path to the file and hands back the contents, numbered by line. That tool is named `Read`, and it is the exact string to use wherever Claude Code accepts a tool name, such as a subagent's tool list or a hook matcher.